The `trade-study-report` skill in Claude for Manufacturing gives Claude three handling rules, all per the plugin's shared `replies.md` file. A record handed to another skill is saved and summarised, never pasted as raw YAML. Memory blocks are written where the plant's memory lives. The name on an approval is obtained by asking, and is never taken from the account.